**Beginner here, and the class names confuse me. There's an "exporter" and a "processor". Which one do I hand to `add_span_processor` to print spans from the Anthropic Ruby SDK on screen?**

Hand it the processor, with the exporter wrapped inside. Build it from the inside out: create a `ConsoleSpanExporter`, pass it to `SimpleSpanProcessor.new(...)`, and give the resulting processor to `config.add_span_processor` within `OpenTelemetry::SDK.configure`.

```ruby
require "anthropic"
require "opentelemetry/sdk"

OpenTelemetry::SDK.configure do |config|
  config.add_span_processor(
    OpenTelemetry::SDK::Trace::Export::SimpleSpanProcessor.new(
      OpenTelemetry::SDK::Trace::Export::ConsoleSpanExporter.new
    )
  )
end

client = Anthropic::Client.new
```

Both classes live under `OpenTelemetry::SDK::Trace::Export`. This configuration prints each span to the console. Place it ahead of the first Claude API call that should be traced, because the tracer provider must be registered by then.